The Civitatis plugin, according to its Claude marketplace listing, is built on real-time inventory and pricing from Civitatis. The listing describes Civitatis as "one of the leading online marketplaces for tours and activities" and says that it covers destinations across Europe, the Americas and beyond.